`litigation-legal:subpoena-triage` and `privacy-legal:triage` appear among the cross-plugin checks (skills from other plugins that students use under supervision) suggested by `build-guide` in the legal-clinic plugin of anthropics/claude-for-legal. The first is offered to a housing clinic for when a client brings in a subpoena, wrapped so the student drafts the response plan but the supervisor signs off. The second is offered to any clinic, if the student is handling a matter where personal data is shared outside the clinic.